**A Go host that does not want to pick one scripting language**

Dmitri's platform team has a Go service that connects an agent to internal Model Context Protocol (MCP) servers. They want the model to write scripts that chain tool calls, but the team has not settled on a scripting language and does not want a runtime tied to only one.

This is a sandbox choice for MCP programmatic tool calling, the pattern where model-written code runs in an isolated environment and only the final result returns to the model. The example runtime for sandboxing any language is Wasmtime, whose host language is Rust, C or Go. The code is compiled to Wasm and then run with capability-based security.

The Go service injects function stubs for the tools, intercepts the calls, and dispatches them as `tools/call` requests. Wasmtime is an example rather than an endorsement, so Dmitri should judge its maturity for his use case.